`SummaryIndexedVectorDB`, the Level 2 Python class in the Claude Cookbook retrieval augmented generation (RAG) guide published July 2, 2024, raises `ValueError` in two places. Its `search` method raises one when no embeddings are loaded. Its `load_db()` method raises another when the pickle file at `self.db_path` does not exist, and the message points to `load_data` for creating a new database.

```python
# in search
if not self.embeddings:
    raise ValueError("No data loaded in the vector database.")

# in load_db
if not os.path.exists(self.db_path):
    raise ValueError(
        "Vector database file not found. Use load_data to create a new database."
    )
```